**When Anthropic's founder's playbook talks about "agents", it means AI that can take actions like running code, not only chat. Right?**

That is right. In "The founder's playbook: Building an AI-native startup", Anthropic defines agents as specialized AI assistants and describes them by four things they can do: read files, run commands, execute code and even browse the web. The definition appears where the playbook explains how the founder's job is changing. It says the founder of an AI-native startup becomes much more an orchestrator of these agents and much less an individual contributor, directing agents alongside other tools and whatever small team the company has.